**Q: Two of our services share one set of Claude API tool definitions. The shared tools list `"code_execution_20260521"` as a caller, but the older service still declares the `code_execution_20260120` tool. Will that mismatch break it?**

It won't. `allowed_callers`, the array that says who may call a tool, accepts both `"code_execution_20260120"` and `"code_execution_20260521"`, and the Claude API treats them as interchangeable. A request that uses either of those code execution tool versions satisfies a tool that lists either caller value.

So your older service works with the shared definitions as written, and the opposite pairing works as well: a request declaring `code_execution_20260521` satisfies a tool that names `"code_execution_20260120"`. One detail matters when you parse responses: blocks always tag the caller as `code_execution_20260120`, whichever version the request declared.